A weather-data company runs its remote MCP server in several regions, and Oluwaseun, the platform engineer, is tired of explaining by email which address to use and which API key header to send. An MCP Server Card, the static JSON description of a remote server defined in SEP-2127, can carry all of it.

The card states the server's name and version and lists one or more remotes, each being an endpoint that a client can connect to. Every remote has three parts:

- a URL, which may contain `{var}` templates;
- the headers and variables that the remote needs;
- the protocol versions that it supports.

Oluwaseun puts a template variable for the region in the URL and declares the API key as a header. The card stays advisory, so the live connection's values override it wherever the two differ.